Saving an allowed setting on a channel can quietly set that channel up in Claude Tag. So can the first use of Claude there, and so can adding Claude to it in Slack, except where Claude is off. After any of these, the channel can appear in the list of channels from the Claude Tag API (beta, Claude Enterprise organizations only). Claude Tag read-only mode permits all three actions, although it refuses deliberate channel setup in the administrative settings of claude.ai.